A telecom's network-diagnostics agents need to call an internal model proxy, and the company already runs a small HTTP service that returns a signed assertion, which the proxy accepts directly. The developer asks whether an OAuth token endpoint must be added too.

It isn't needed. On a self-hosted Claude Managed Agents server with `inference.provider: gateway` and `inference.credentials.supplier: oauth_exchange`, the required piece is `inference.credentials.assertion.url`, the URL of an HTTP callback that returns a signed assertion. The `inference.credentials.exchange.*` settings, which trade that assertion for a token, are optional as a group. Leave them all out and the server sends the gateway whatever the callback returns.

```yaml
inference:
  provider: gateway
  credentials:
    supplier: oauth_exchange
    assertion:
      url: "https://signer.example.com/assertion"
      auth:
        type: bearer_file
        token_file: /etc/cma/callback-token
```

The `assertion.auth.type` setting shown here is required too.